**Q: If I get one permission rule wrong in our `managed-settings.json`, does Claude Code throw out the entire policy?**

No. When a managed settings file, MDM profile, registry value or server-managed payload fails schema validation, Claude Code works in two stages. First it skips each individual entry that it can repair, and a single invalid permission rule is a typical example. You get a warning for every entry skipped. After that, any value that still fails validation is dropped. The exception is a value belonging to a key that fails closed, meaning a key that falls back to a restrictive reading when invalid; those values aren't dropped. This covers schema errors only: a file that isn't parseable as a JSON object makes Claude Code refuse to start.